To let a tester in from across the office, Kwame added the machine's network address to the MCP Inspector's configuration as `ALLOWED_ORIGINS=http://192.168.1.50:6274`. Since then, browsing from his own desk through `localhost` has stopped being accepted, although he never removed it from anything.

In effect he did remove it. In the MCP Inspector, the testing tool for Model Context Protocol servers, `ALLOWED_ORIGINS` lists the browser origins that are accepted, and it replaces the default list rather than merging with it. Once set, it has to name every origin he browses from, including the loopback forms he wants to keep:

```
ALLOWED_ORIGINS=http://localhost:6274,http://127.0.0.1:6274,http://192.168.1.50:6274
```

Both `localhost` and `127.0.0.1` appear here as separate entries alongside the LAN address, and each entry includes its `http://` scheme, which is required.